**Action delays in a computer use implementation**

An action delay is a short pause that your application inserts after running an action requested through Claude's computer use tool. Some applications need time to respond, and the pause lets the UI update. This Python helper clicks and then waits half a second by default; `click_at` stands for your own click function:

```python
def click_and_wait(x, y, wait_time=0.5):
    click_at(x, y)
    time.sleep(wait_time)  # Allow UI to update
```